A freight scheduling tool asks Claude Opus 4.7 to plan routes around driver hours, delivery windows and truck capacity. It runs on a cheap setting, and the plans skip steps. The developer keeps piling instructions into the prompt to coax deeper analysis.

When Claude Opus 4.7 reasons shallowly on a complex problem, the recommended move is to raise effort instead of prompting around the weakness. Effort, set through `output_config.effort` in the Messages API, decides how many tokens Claude spends, thinking included when it is active. In the Python SDK, add this to `client.messages.create`:

```python
output_config={"effort": "high"}
```

Sometimes dispatchers need fast answers and effort has to stay low for latency. In that case, add targeted guidance to the prompt, for example: "This task involves multistep reasoning. Think carefully before responding."